An `import` block for an existing Claude agent is in place at a veterinary clinic's appointment-reminder startup, and the developer wonders whether she has to type out the matching resource definition herself.

With the Anthropic Terraform provider, Terraform can write most of it:

```bash
terraform plan -generate-config-out=generated.tf
```

The command puts the resource block in `generated.tf`, but that file isn't ready to apply. Three kinds of values are absent from imported resources. Secrets can't be imported, skill files can't be imported, and URLs are left `null` because they are sensitive. Her agent's `mcp_servers` entries, for example, need their URLs filled in.

She adds the missing values in `generated.tf`, then runs `terraform plan` to check the result. Running `terraform apply` is the step that finishes the import.